**Keeping workshop participants off bulk jobs**

For a weekend coding workshop, an instructor hands out a role that lets students chat with Claude through Claude Platform on AWS. She wants them experimenting one message at a time, with no way to submit bulk jobs or read the ones her own course tooling runs.

An IAM `Deny` statement over the three batch inference actions blocks batch processing for that role:

```json
{
  "Effect": "Deny",
  "Action": [
    "aws-external-anthropic:CreateBatchInference",
    "aws-external-anthropic:GetBatchInference",
    "aws-external-anthropic:ListBatchInferences"
  ],
  "Resource": "*"
}
```

No extra action is needed to hide batch output. `GetBatchInference` authorizes two routes, the one for batch metadata and the one for batch results, so denying it closes both reads. Real-time calls continue through a separate Allow for `aws-external-anthropic:CreateInference`.